**Skills** and **Artifacts** are two settings in **Organization settings** that an Owner checks when setting up Claude Science (beta) in a HIPAA organization. **Skills** should be on. **Artifacts** should also be on if the organization wants interactive viewers, comments and the LaTeX editor. Applying the unified HIPAA configuration can turn both off. Before turning them on, the Owner should review what the organization's Business Associate Agreement (BAA) covers.